When harvest season ends, an agricultural cooperative wants Claude in its dispatch channel to behave the way it did originally. The developer tried erasing the seasonal value by sending `null` and got a `400`.

The setting is `reply_mode` in the Claude Tag API, a beta limited to Claude Enterprise organizations (header `experimental-claude-tag-2026-10-21`). A stored reply mode can't be cleared, so `null` sent to a channel that stores one is refused. The way back to Claude's default behavior is to store the `automatic` mode through Update Slack Channel:

```json
{"settings": {"reply_mode": {"type": "automatic"}}}
```

Under `automatic`, called **Respond automatically** in claude.ai, Claude reads the channel and replies when it can help, though it can stop reading a quiet or busy channel on its own. `null` is harmless only for a workspace or a channel that stores no reply mode, where it changes nothing.